# Unattended commands after an SSH engine ends

Commands can run on an SSH host while no one is at the device. In a Claude Desktop SSH remote session, an engine (the Claude Code process on the host) that ends mid-turn can be replaced by a new one, and Claude Desktop tells Claude to continue. That turn keeps the session's permission mode, to the extent the managed configuration still permits it. A session in auto mode or bypass permissions mode therefore lets Claude call tools and run commands unprompted. Administrators restrict this with two keys: `autoModeEnabled` and `disableBypassPermissionsMode`.